**I've written a few Claude Code commands myself and I'm curious about the plumbing. My guess is that `/ralph-loop` hands whatever I typed to a shell script that sets things up. Is that right?**

Yes, that's how it works. The `/ralph-loop` command in the Ralph Loop plugin initializes the loop by executing the plugin's setup script, `setup-ralph-loop.sh`, and passing along the user's arguments. In `plugins/ralph-loop/commands/ralph-loop.md`, the line "Execute the setup script to initialize the Ralph loop:" is followed by a fenced block marked with an exclamation point:

````
```!
"${CLAUDE_PLUGIN_ROOT}/scripts/setup-ralph-loop.sh" $ARGUMENTS
```
````

The script's path is built from `${CLAUDE_PLUGIN_ROOT}`, and `$ARGUMENTS` carries what you typed: the task prompt plus `--max-iterations` or `--completion-promise` if you supplied them.